**The message formatting restriction on programmatic results**

One message formatting restriction applies in programmatic tool calling, the Claude API feature that lets Claude's code call your tools from a code execution container (`code_execution_20260120` or later). It covers the user message that answers pending programmatic calls: every block in that message must be a `tool_result`. No other block type, `text` included, can share the message. A message that satisfies the restriction looks like this:

```json
{
  "role": "user",
  "content": [
    {
      "type": "tool_result",
      "tool_use_id": "toolu_def456",
      "content": "[{\"customer_id\": \"C1\", \"revenue\": 45000}]"
    }
  ]
}
```